# Streaming a Claude response with the Anthropic Ruby SDK

The Anthropic Ruby SDK has a helper for receiving a response piece by piece: `client.messages.stream`. Its return value is a `MessageStream`, an `Enumerable` with two jobs. It emits events as the response arrives, and it accumulates messages from them.

The simplest way to consume it is `.text`, which iterates over only the text deltas, the small fragments of text that make up the answer. In the code below, `anthropic` is the SDK client:

```ruby
stream = anthropic.messages.stream(
  max_tokens: 1024,
  messages: [{role: :user, content: "Say hello there!"}],
  model: :"claude-sonnet-5-6"
)

stream.text.each do |text|
  print(text)
end
puts
```

For more than plain strings, iterate over the stream itself and match each event against classes in the `Anthropic::Streaming` namespace. This loop replaces the `.text` loop above:

```ruby
stream.each do |event|
  case event
  when Anthropic::Streaming::TextEvent
    print(event.text)
  end
end
```

A `TextEvent` is yielded each time the API returns a text `content_block_delta` event. It carries the new fragment in `event.text`, such as `" there"`, and the text gathered so far in `event.snapshot`, such as `"Hello, there"`. The event types that the SDK documents are only the ones it extends; they are not the full list of events that the API returns.

The underlying HTTP stream ends in one of three ways. It is cancelled once the `MessageStream` has no events left, it is cancelled if you `break` while consuming it, and it can be closed early with `stream.close`, which aborts the request.